A city-events app tags thousands of listings a day and also writes weekly roundups. Its developer wants lower per-token prices than Claude Opus 5's $5 / $25 without shrinking the amount of text each request can hold.

Two current models cost less and keep the same limits:

| | Claude Sonnet 5.6 | Claude Haiku 5.5 |
| --- | --- | --- |
| Input / output per million tokens | $2 / $10 | From $0.10 / $0.50 |
| Thinking | Adaptive (always on) | Adaptive |
| Reliable knowledge cutoff | Oct 2026 | Jun 2026 |

Each has a 1M-token context window and a 128K maximum output on the synchronous Messages API. Each also defaults to `medium` on the Claude API for effort, the parameter that steers how much the model thinks.

Claude Haiku 5.5 has the lower starting price, which suits a test on the high-volume tagging. Claude Sonnet 5.6 has the later cutoff.